# Briefing: Spaces in the Confluence Cloud v2 API

**Background.** The confluence plugin in Anthropic's claude-tag-plugins GitHub repository ships a confluence-api skill. Its `references/api.md` file is an endpoint reference for the Confluence Cloud REST API, and spaces are one topic among many. The others include pages, body formats, blog posts, comments, attachments, labels, versions, content properties, CQL search, content conversion, storage format macros, users and groups, and space permissions.

**Creating a space.** The call is `POST /api/v2/spaces`, with this body shape:

```
{"name","key","alias","description":{"representation":"plain"|"view","value"},"roleAssignments":[...]}
```

The roles that are available can be listed with `GET /api/v2/space-roles`.

**What hangs off a space.** Paths under `/api/v2/spaces/{id}/` take the numeric space ID, which can be looked up from the key with `?keys=ENG` on the space list endpoint (ENG is an example key). The `labels` path returns the space's own labels, while `content/labels` returns labels used on content inside the space. The `properties` path holds arbitrary JSON and supports GET and POST. Permitted operations are at `operations`, and permission grants are at `permissions`.

**Walking the content.** `GET /api/v2/spaces/{spaceId}/pages` lists the pages of a space, with `depth` set to `root` or `all`. From any one page, `GET /api/v2/pages/{id}/descendants` moves downward with a `depth` between 1 and 10, defaulting to 2. In the other direction, `GET /api/v2/pages/{id}/ancestors` gives the chain from root to parent and excludes the starting page.